**Q: I just joined a team that plans everything in Linear, and I keep pinging people to ask where things stand. Someone told me I can just ask inside Linear and get answers based on our own work. True?**

Your colleague has it right, going by Linear's Claude Marketplace listing. Under the heading "Find answers quickly," the listing says users can ask questions about ongoing work and get answers grounded in their team's workspace. Linear is a product development system for engineering, product, and design teams, and the listing marks it "Powered by Claude." It also says that Claude in Linear Agent lets teams build using context from their issues, projects, documents, and connected tools.